**Q: I'm a paralegal setting up our files. How is the trademark memo from the ip-legal clearance skill organized, and what does it record about the mark itself?**

The memo template for `/ip-legal:clearance`, in Anthropic's claude-for-legal repository, has six sections: Proposed mark, Knockout issues, Similar marks check, Confusion factors (flags for attorney review), Recommended next steps, and Citation verification. The Proposed mark section records the exact text of the mark with any stylization, the mark type (word, design or composite), the goods or services, the Nice class numbers with one-line descriptions, and the jurisdictions. It also names the confusion test applied, meaning the multi-factor likelihood-of-confusion test: du Pont, Polaroid, Sleekcraft or other. The memo must give the reason that test is the right one.